**Worked example: interpreting three Claude project activities**

An administrator reads these shortened records from the Compliance API's `GET /v1/compliance/activities` feed. The counts are illustrative, and common fields such as `actor` are omitted.

```json
[
  {
    "type": "claude_project_file_access_failed",
    "claude_file_id": "claude_file_01HX...",
    "claude_project_id": "claude_proj_01HX..."
  },
  {
    "type": "claude_project_file_bulk_deletion_audit_truncated",
    "claude_project_id": "claude_proj_01HX...",
    "audited_count": 40,
    "requested_count": 55
  },
  {
    "type": "claude_project_document_uploaded",
    "claude_project_document_id": "claude_proj_doc_01HX...",
    "claude_project_id": "claude_proj_01HX...",
    "purview_sensitivity_labels": null
  }
]
```

The first record shows an unsuccessful attempt to access a project file. Both IDs are required on this type, and `claude_file_id` identifies the file that the request tried to reach.

The second record, a `ClaudeProjectFileBulkDeletionAuditTruncated` object, reports a failed bulk deletion that covered more files than the audit log recorded one by one. The request asked to delete 55 files and 40 received an individual audit record, which leaves 15 without one.

The third record is a document upload. Its `purview_sensitivity_labels` field describes the Microsoft Purview sensitivity labels of the file that the text was extracted from, and it takes the form `Found`, `NotApplicable`, `Unreadable`, `NotChecked` or null. Here it is null, so no answer was recorded and nothing follows about the file's labels. Had it listed labels, the administrator would treat them as grounds for an alert and not as proof of classification, because they originate in unsigned text within the file. Those values also stay outside the encryption of a customer-managed key, where the organization has one.